Showing Claude the elapsed time, together with a statement that time matters, is a lever for Claude API workloads where wall-clock duration counts. Anthropic's published runs that used it finished sooner and cost less per task, and their scores fell by a small amount. That loss makes it a tradeoff and not a free win, so it needs validation on your own workload and model before it is kept.